**Can I try the IP allowlist with just my team's addresses first?**

*I'd like to save an allowlist with one office's IP range and add the rest later. It only affects our team, right?*

It affects everyone. IP allowlisting (beta) on Claude Platform applies to your entire organization, and any address left off loses access to the covered endpoints and to the Claude Console. Saving a partial list can lock people out.

First collect the public IPv4 and IPv6 addresses or ranges that traffic leaves from, for every network the organization uses. Bear in mind that home and mobile addresses can change without notice. Then have an organization admin add all of them before saving the allowlist. For Claude Managed Agents, the feature works only on the first-party Claude API.